Searching SPIRE Server's settings for a place to name the token's recipient, the developer of a florist's order-note writer comes up empty. She wants the identity tokens her workload sends to the Claude API to be addressed to Anthropic.

She should look at the workload instead. In Workload Identity Federation (WIF) with SPIFFE, the workload obtains a JWT-SVID (a signed JWT holding its SPIFFE identity) from the SPIFFE Workload API, and that API makes the caller supply `aud` at the moment of the fetch.

There are two places she can put it. If spiffe-helper fetches tokens for the workload, the value goes in its `jwt_audience` setting. If her code talks to the Workload API itself, she passes the value in the `FetchJWTSVID` call. Either way it is `https://api.anthropic.com`, the same value used in the federation rule's `audience` matcher.